Prompt caching on the Claude API reuses a stored prompt prefix, and it performs best on content that is stable and reusable. Good candidates are system instructions, background information, large contexts, and frequently used tool definitions. Cached content should go at the beginning of the prompt for best performance. After setup, cache hit rates deserve regular analysis, with the strategy adjusted as needed.